**Q: Here's the scenario that keeps me up: we ship, and a week later somebody finds a regression. Does Cosmos by Harness help after release, or is it finished at deploy?**

It continues after release. The Claude Marketplace listing for Cosmos by Harness describes a capability named "Findings back to fixes" for problems that turn up after code ships. Three kinds of finding are named: a vulnerability, a failed test, or a regression. When one of them appears, Cosmos prepares a correction and verifies it against the required checks. In your scenario, the regression would be the finding, and Cosmos would prepare the fix and verify it against those checks.